Per-lever measurement is the check that follows each applied Claude API cost lever (one change intended to reduce spend). The eval covering that lever's traffic class is run again, and two results are read together: pass rate and cost per task. They are compared with the configuration most recently kept. Only the first lever is compared with the original baseline. When a lever saves money but gives back accuracy, it does not count as an optimization, so it is reverted and the reason is recorded.